Twenty-four hours for an early warning, then 72 hours for a fuller notification: these are the first reporting deadlines the Linux Foundation's steward faces when the Model Context Protocol (MCP) project escalates an actively exploited vulnerability or severe incident. Two moments are written into the advisory, where one exists: the time MCP first became aware of the problem and the time the steward was told. The deadlines come from the EU Cyber Resilience Act (CRA).